**Q: An owner put our build channel on a restricted runner pool in claude.ai. What can my Claude Tag API code still do with that channel's environment?**

It can read the environment and send the same value back. A restricted pool is a self-hosted runner pool limited to some members. In the Claude Tag API (beta, Claude Enterprise organizations only), a read returns the pool's `ccpool_` ID in `environment_id` like any other ID. Resending that ID to the level that stores it, here the channel, leaves the environment unchanged.

Changing the environment or clearing it returns `400` with `runner_pool_restricted`, and that holds for a workspace on such a pool as well. A refused request that also set the channel up gets `slack_channel_set_up_settings_refused` instead. An organization owner moves the channel off the pool in claude.ai.